# Code review: a `file://` resource handler for MCP 2026-07-28

This Python fragment comes from a Model Context Protocol (MCP) server that answers `resources/read` for files under one directory. The team is moving it to the 2026-07-28 revision of the specification.

```python
import os

ROOT = "/srv/notes"
NOT_FOUND_CODE = -32002

def resolve(requested_path):
    return os.path.join(ROOT, requested_path)
```

**Comment 1, blocking: the path is not sanitized.** The function joins client input to the root with no check, so a value such as `../../etc/hosts` leaves the directory. The 2026-07-28 revision made this a hard rule: servers MUST sanitize file paths to prevent directory traversal attacks when they serve `file://` resources. One possible fix follows.

```python
def resolve(requested_path):
    root = os.path.realpath(ROOT)
    full = os.path.realpath(os.path.join(root, requested_path))
    if os.path.commonpath([root, full]) != root:
        raise ValueError("path outside root")
    return full
```

**Comment 2, blocking: the not-found code is the old one.** SEP-2164 replaced `-32002` with `-32602`, the Invalid Params code, to bring the resource-not-found error in line with JSON-RPC. Set `NOT_FOUND_CODE = -32602`.

**Comment 3, blocking: the caching fields are missing from this change.** Under the `CacheableResult` interface (SEP-2549), a `resources/read` result needs both `ttlMs` and `cacheScope`. Choose `ttlMs` as the number of milliseconds for which the response counts as fresh, because clients use that hint to cache and to cut polling. Choose `"public"` or `"private"` for `cacheScope`, which decides whether shared intermediaries may cache the response. The requirement also covers `resources/list`, `resources/templates/list`, `tools/list`, `prompts/list` and `server/discover`. Existing `listChanged` notifications stay, since the new fields complement them.